A connector's permission screen, where a person allows an OAuth client to access their account with your product, must carry three details during sign-up with Claude (beta):

* The name of the requesting client
* The host of that client's `redirect_uri`
* The email address of the person's account with your product

The third item guards against a specific trick. A browser can be led to log in to the wrong account, for example through an emailed sign-in link, and the visible address lets the person notice.